**`blockReadsOutsideWorkingDirectories` where the sandbox doesn't run**

`blockReadsOutsideWorkingDirectories` keeps confining Claude's file tools in Claude Desktop Code sessions even where the shell command sandbox is absent. That covers three cases: Windows, Linux without the `bubblewrap` and `socat` packages, and the configuration in which `allowedEgressHosts` contains `*` while `allowedWorkspaceFolders` is unset. Its reach in those cases is limited. The key hides no files from shell commands there, and only some commands need approval.